**`low` versus higher effort levels: choosing by job**

The `low` effort level in the Claude API fits simple or speed-sensitive tasks and can significantly reduce both response time and cost. Higher levels spend more tokens for more capability, which benefits agentic coding and complex reasoning. These pairings are guidance only: how much a level matters varies with the type of task, so performance should be evaluated on the application's own use cases ahead of deployment.